An operations dashboard that Hana maintains reads the first system message of each Claude Agent SDK session and shows which MCP (Model Context Protocol) servers are up. Too many appear as `pending`, and she has been thinking about polling on a timer.

Setting `MCP_CONNECTION_NONBLOCKING` to `0` makes startup itself wait for the whole batch of MCP connections before Claude Code sends the init message, the `system` message that reports each server's status. The wait is capped at 5 seconds by default. To change the cap, Hana sets `MCP_CONNECT_TIMEOUT_MS` to a number of milliseconds, for example `10000` for ten seconds.

The cap doesn't cancel anything. A server that is still pending when time runs out keeps connecting in the background, so her dashboard may still show an occasional `pending` entry for a very slow server.